**Separating the agent layer from the infrastructure layer: Quantium's view**

Quantium is an AI and data analytics company headquartered in Australia that designs, builds and deploys AI agents for large enterprise clients. In a Claude Enterprise customer Q&A with Anthropic, Justin Spratt, who works on AI partnerships at Quantium, drew a distinction between two parts of an enterprise AI deployment. One is the infrastructure layer, the cloud platform an organization already runs on. The other is the agent layer, where AI agents are built and run. Quantium itself builds agents on hyperscaler platforms, the large cloud providers, naming Amazon Bedrock and Google Agent Platform.

Spratt argued that most enterprises have not yet noticed that these two layers can be decided separately. In his words, "the agent layer doesn't technically have to be tethered to the infrastructure layer. They treat it as a single decision. It isn't."

He did not claim the layers are unrelated. An organization's data still has to reach a model before it produces any value. His point was that interoperability between the hyperscalers is real, so the choice of where data lives need not dictate where agents are deployed. The more sophisticated digital-native customers Quantium works with, he said, already treat the agent layer as a separable choice.

Once the two decisions come apart, partnerships with data platforms become important, according to Spratt. He gave this as the reason Quantium has a relationship with Snowflake and Databricks. He described their governance layer and pipelines as strong, and said that for customers who separate the layers, data governance is a gating issue.